`checkout_handoff` in Claude Commerce Agents, Anthropic's anthropics/commerce-agents repository, returns the hosted checkout URL for a cart, or one entry per seller for a marketplace. The executor inserts that return value into the checkout card's payload after the model's call has been made, which means the URL never goes through the model. In the examples, the cards link only `https` URLs. Once payment completes, an app event should be queued on the session so that the next turn knows about it.